**I assume the standard admin login in Anthropic's `ant` CLI covers organization webhooks too, since they're organization-level. Correct?**

That assumption is wrong. Organization webhooks are an exception, and they need a different way of signing in.

The usual admin sign-in requests the `org:admin` scope under a separate profile:

```bash
ant auth login --profile admin --admin
```

It requires the admin role, and it's the route to organization commands for the Admin API, such as `ant organization:users list`, which lists your organization's members. It isn't the sign-in to use for organization webhooks. For those, follow Anthropic's separate procedure, titled "Sign in for organization webhooks", and treat it as its own step in any admin workflow that includes webhooks.